# Troubleshooting: a Claude Cowork task did something you didn't intend

**Symptom: the work used the wrong sources or ran steps in a strange order.**
When Claude begins a task in Claude Cowork, it lays out its plan in the progress tab. Skim that plan as soon as it appears and ask three things: does it make sense, are the steps in the right order, and is it drawing on the right sources? Redirect Claude if any answer is no.

**Symptom: Claude is opening files or sites you never mentioned.**
Stop the task. The same applies when the scope creeps beyond your request. You aren't expected to validate each command, only to watch for unexpected patterns, and the feeling that "something feels off" is a signal worth acting on.

**Symptom: a message, post or share went out that wasn't quite what you meant.**
The usual cause isn't a failed safeguard. Most mistakes come from someone clicking through a confirmation prompt for an action slightly different from the intended one. Stay in the "Ask before acting" permission mode for anything that sends, posts or shares, and read every confirmation before approving it.

**Symptom: a file is gone.**
Claude doesn't delete without asking, yet approving the wrong confirmation costs you the file all the same. The protection has to be in place before the task starts. Back up anything that can't be regenerated, such as old client deliverables or contracts that can't be re-issued, to a place outside Cowork's reach. A cloud backup, a separate folder or an unconnected drive all serve.